Replacing dashboard navigation with plain requests is the stated aim of one Claude marketplace connector for People Ops teams. A user might type "Who hasn't finished their reviews in the Q3 cycle?" to Claude in place of clicking through screens. By the listing's account, the entire review workflow of the AI-powered performance review platform Windmill becomes available in Claude this way. The connector that does it is Windmill HR.